**A pairing session: why a report generator with no live display still streams from Claude**

**Imre:** Nobody watches this job run. Why does it open a stream?

**Noor:** Look at `max_tokens`. For large values, the Anthropic SDK requires streaming to avoid HTTP timeouts. The server-sent events keep the connection alive. This is the Python version:

```python
client = anthropic.Anthropic()

with client.messages.stream(
    max_tokens=128000,
    messages=[{"role": "user", "content": "Write a detailed analysis..."}],
    model="claude-opus-5-6",
) as stream:
    message = stream.get_final_message()

for block in message.content:
    if block.type == "text":
        print(block.text)
```

**Imre:** Does the downstream code change?

**Noor:** No. `get_final_message()` collects all the events into a complete `Message`, the same object that `client.messages.create()` would return.

**Imre:** Our Go service calls `client.Messages.New()`.

**Noor:** There you open with `.NewStreaming()` and collect with `message.Accumulate()`. C# replaces `client.Messages.Create()` with `.CreateStreaming()` plus `.Aggregate()`. PHP replaces `$client->messages->create()` with `->createStream()` plus `MessageAccumulator`. Java and Rust both start from `client.messages().create()`; Java moves to `.createStreaming()` with `MessageAccumulator`, and Rust to `.create_stream()` with `.accumulate()`. TypeScript and Ruby keep `.stream()`, finishing with `stream.finalMessage()` and `stream.accumulated_message` respectively.

**Imre:** And if we change clouds?

**Noor:** Messages API streaming has stable status on Microsoft Foundry, on both the Anthropic managed and Google managed forms of Claude Models on Google Cloud, on Claude Platform on AWS, on Amazon Bedrock, and on the Claude API. The caveat is Bedrock's `bedrock-runtime` endpoint: streaming is stable there, but it doesn't use plain server-sent events.